Slack's perspective on building teams of people and AI agents comes from the company's Chief Product Officer, Jaime DeLanghe. Readers who want to hear from a company other than Anthropic can find that conversation in Claude Academy's collection "Building effective human-agent teams". Its title is "Turning conversation into knowledge: how Slack builds human-agent teams", and it is grouped with the company insights.